**Check files** is the beta Inference hooks switch, for Claude Enterprise organizations, that sends the AI security server a file frame, a verdict request about a covered file. It needs a server that has rules for file frames. The protocol tells a server to allow any frame type it doesn't recognize, so a server that hasn't been updated normally answers `allow`. Such a server allows every file, and the **Failure handling** setting doesn't change that. Add the file frame rules first, then turn the switch on.